How a gap in Security posture polling gets filled depends on its length. Each scheduled run re-reads its full 4-hour window of the Compliance API Activity Feed, so you can end a run whose request keeps failing after retries and leave the window to the following run. An outage of more than 4 hours outlasts that window, and the activities missed during it are picked up by the next daily re-read.